The dcf-model skill in Anthropic's financial-services repository sets a recalculation step before a standalone Discounted Cash Flow model file built with Python/openpyxl is delivered. Claude is told to run:

```
python recalc.py model.xlsx 30
```

Any errors that turn up must be fixed until the status reads "success". The skill requires zero formula errors, naming #REF!, #DIV/0! and #VALUE! as examples of what may not remain.